**A plugin's local MCP server fails to start or to communicate**

Stray `print` or `console.log` statements are one thing to look for when Claude Code cannot communicate with a plugin's local Model Context Protocol (MCP) server, along with incorrect use of stdin/stdout and badly formatted JSON-RPC. A server that never starts calls for different checks: whether its command exists and can be executed, whether paths and permissions are right, and what the logs from `claude --debug` show. These checks make up the troubleshooting guidance for stdio servers in the mcp-integration skill of the plugin-dev plugin.